The error-to-fix table in the tres-report-create skill (TRES Finance plugin for Claude Code) covers, by its author's account, every failure mode seen against production. Three of its rows concern GraphQL errors:

- `Variable '$X' of type 'A' used in position expecting type 'B'`: re-declare `$X` as `B` and re-validate.
- `Unknown argument 'X' on field 'Y'`: switch to a query that exposes the filter, often `transaction`, or drop it.
- `Variable '$X' is never used`: make it a real argument on the query, or remove it.